**Q: Writing a pre-flight checklist for whoever creates our Console Admin API key. What has to be true first?**

Check these three things:

1. **You're in a Claude Console organization.** An individual Console account has no way to create an Admin API key, so set up an organization first.
2. **The person creating the key holds the admin role** in that organization.
3. **The Compliance API is already enabled, if the key will read its Activity Feed**, which is the record of organization-wide activity events.

The third item depends on order. A key created before the Compliance API was enabled can't read the Activity Feed, and the remedy is to replace it with a newly created key.